Halfway through reviewing a lease, the progress spinner in a tenant-advice app vanishes and the page announces "Done," though the summary never arrives. The TypeScript backend drives a Claude Managed Agents session and leaves its event loop at the first sign that the agent has gone quiet.

That sign, the `session.status_idle` event, is not proof of completion. A Managed Agents session goes idle briefly in the middle of work: between parallel tool executions, while it waits for a `user.tool_confirmation` (the client's allow-or-deny answer for a tool call), or while it waits for a `user.custom_tool_result` (the output of a tool that the client runs itself). Exiting at any of those moments abandons the job.

The fix is to read the event's `stop_reason.type`. Stay in the loop when it is `requires_action`, and leave on any other value or on `session.status_terminated`.